Writing more material of the kind a model is already failing to reach is a poor use of an improvement round for a Claude-powered app. What needs changing is the arrangement: facts repeated in several places are merged into a single table, one oversized file is broken up, or the routing is corrected. In hill-climbing against a fixed eval, this reorganization of the tuned artifact is the remedy for failures placed in the structural bucket.